**Symptoms of a scoping problem**

When one task pulls in several skills at once, bringing extra overhead and instructions that may contradict each other, the skills were probably cut too small. When a skill is difficult to trigger for exactly the right tasks, it likely covers too much ground. These are the two failure patterns of scope in Agent Skills, with overly narrow coverage behind the first and overly broad coverage behind the second.